Artifacts are standalone, interactive outputs that Claude creates in a dedicated window alongside the conversation. They are the usual form for an interactive tool: ask Claude for something like an anatomy explorer, and it typically builds the result as an artifact automatically. The tool appears already rendered and ready to use in that window next to the chat.